A platform that resells Claude access to businesses is planning its quarter, and the product manager asks which customers must be registered individually with Anthropic.

The mechanism is the Claude Platform user profile, which lets Anthropic tell one end customer's requests apart from others'. Whether it is mandatory depends on who the requests are for:

- End customers who get zero data retention (ZDR) from the platform on certain models: required.
- End customers who use an Anthropic program, such as the Cyber Verification Program, through the platform: required.
- Other end customers: required if Anthropic has told the platform that it must use user profiles.

The manager sorts the customer list into these groups. For each customer that needs one, the team creates a profile once with `POST /v1/user_profiles` and sends its `uprof_` ID on every request for that customer.